**Q: I figured a plugin's served version and its latest version are always the same ID, so I only store one. Safe?**

Store both, because they can differ. Get Plugin (`GET /v1/organizations/plugins/{plugin_id}`) in the Claude Enterprise Plugins API reports them in separate fields, `latest_version_id` and `served_version_id`, each holding an ID that starts with `pluginver_`. A boolean, `served_version_pinned`, accompanies them. In this example response the two IDs don't match and the boolean is `true`:

```json
{
  "latest_version_id": "pluginver_01KaZmQpRsTuVwXyZ2b4c6d8",
  "served_version_id": "pluginver_01K9wPcHd4Rm2Tx8Vq6Ln3Sb",
  "served_version_pinned": true
}
```

Code that keeps only one of those IDs would lose the distinction for a plugin like this one.